**Build order in the Claude Academy reminder project**

The reminder project in Claude Academy's "Building with the Claude API" course implements its three custom tools one at a time, starting with the simplest one. Custom tools are capabilities the developer builds for Claude to call, and this project has one for the current date time, one for adding a duration to a date time, and one for setting a reminder. The incremental order lets a developer understand how tool calling works before building more complex functionality.